A project wraps up, and its Slack channel no longer needs Claude. One Python request handles it without disturbing the rest of the channel's configuration:

```python
client = anthropic.Anthropic()

channel = client.beta.organization.claude_tag.slack_channels.update(
    "slch_011CZkZmRt4vNq8sHbYw2KdX",
    settings={"enabled": False},
)
```

In the response, stored settings appear and inherited ones don't. The switch used here is the Claude Tag setting `enabled` (`Enabled` in the C# and Go SDKs), changed through the Claude Tag API, a beta offered only to Claude Enterprise organizations.